**Three steps for more progress updates from Claude Fable 5.1**

Progress updates are the model's notes to the user during tool use. When Claude Fable 5.1 gives too few, work in order. First, confirm the client requests them through `thinking.display`. Second, remove lines that suppress narration, such as "hold all findings for the final response." Third, if more are still wanted, as in human-in-the-loop work, add a short system prompt line:

```text
Before you start, say in a line what you're about to do; brief updates while you work help the user follow along. Close with a short recap that stands on its own — what you found, what you did, and what's next — so a reader who only sees the last message has the full picture.
```